**No KMS key on our side yet. Is that a blocker for Enterprise Frontier Safeguards on Claude Platform on AWS?**

It isn't. Enterprise Frontier Safeguards (EFS), which is in beta, treats your own encryption key as optional, and a workspace without one uses an Anthropic-managed key. The bucket is different: you can't use EFS without your own storage bucket, so that is the resource to line up first.

Both resources are added in the same place. Open the Claude Console from the AWS Console, go to the Data retention page, and select **Organization** at the top of the page. Add the bucket there, and register a key there too if you want one. Attaching a customer-managed key to a workspace is permanent.